After weeks of tightening instructions and adding guardrails, a developer at a cloud backup service sees ticket-routing accuracy level off. The classifier uses the Claude API, and the remaining mistakes come from several different causes.

In complex scenarios, three strategies are worth considering beyond standard prompt engineering techniques and guardrail implementation strategies:

- **A taxonomic hierarchy** suits cases with 20+ intent categories. Intents go into a tree, with classifiers at every level. Multiple classifiers can add latency, and Anthropic recommends Haiku, the fastest model.
- **A vector database with similarity search** suits highly variable tickets. It retrieves the most relevant examples for each query from a dataset.
- **Explicit edge-case handling** suits expected trouble spots, such as implicit requests, emotional messages and multi-issue tickets. The prompt gains instructions or examples for each.

The developer can group the misrouted tickets by cause and match each group to a strategy.